Comparing how variable two metrics are when they sit on different scales calls for the coefficient of variation, computed as StdDev / Mean. Skewed data calls for the interquartile range, the span from p25 to p75 (the 25th to the 75th percentile), which holds up against outliers. Normally distributed data calls for standard deviation. A quick sense of extent comes from the range, max minus min, with the caveat that outliers affect it. These four pairings of need and measure are set out in the statistical-analysis skill, which ships in Anthropic's Data Analyst plugin.